Accuracy of 100% is the requirement Aaron Dignan set for a finance product, and he said it rules out the more common approach of using a simple harness, giving the orchestrator a bunch of tools, and crossing your fingers. His team wanted failures that can be followed back to one classifier or one call, so that a fix reaches all users. Dignan, VP of Product & AI at Rocket Money, said this need produced the somewhat unusual blueprint and harness behind Rowan, the company's assistant built on Claude.